Capacity for Claude Code cloud sessions is provisioned on demand, so a new session that couldn't get a virtual machine is worth trying again a minute later. It also helps to see whether status.claude.com lists a cloud session incident and to verify that your GitHub connection has access to the repository. A failed VM allocation shows up in one of two ways: the session hangs at the provisioning step, or it fails with the error `Session creation failed`.